**Picking up an imported conversation in Claude Desktop**

*My import from Claude for Government Web finished. Where did everything end up, and are the old chats read-only now? I assumed I'd have to start fresh ones.*

You can keep going in them. Imported conversations show up in the Claude Desktop sidebar, and imported projects are listed under **Projects**. To continue a conversation, open it and send a message. The first time you do this in each imported conversation, Claude asks you to confirm, and you select **Trust and resume**. Because the confirmation is per conversation, expect to see it again when you first continue a different imported chat.